**Quick check: when I flag bad streamed tool input to Claude, does `content` take the `INVALID_JSON` object directly?**

It takes the wrapper serialized to a string. When fine-grained tool streaming on the Claude Messages API leaves you with unparseable input, return a `tool_result` block with `is_error` set to `true`:

```json
{
  "type": "tool_result",
  "tool_use_id": "toolu_01A09q90qw90lq917835lq9",
  "is_error": true,
  "content": "{\"INVALID_JSON\": \"<the unparseable input you received>\"}"
}
```

The escaped quotes in `content` show that the value is a string containing JSON. Replace the placeholder text with the raw input you accumulated, and let a JSON library do the escaping. This pattern does not apply to a strict tool call whose block stays open; omit that call from your next request.